Kenji is building an internal dashboard of GitHub connections for his organization's Claude Code setup. One column should show which of the two Apps each connection belongs to, yet many rows come out blank, and he assumes that his parser is dropping data.

His parser is probably fine. In the Claude Compliance API feed (`GET /v1/compliance/activities`), the activities `github_app_installation_linked` and `github_app_installation_unlinked` have an optional `github_app` field that names the GitHub App an installation belongs to. Its schema allows `"claude_approvals"`, `"unspecified"` or null. The field is set only for the Claude Approvals GitHub App, as `claude_approvals`. When it is absent, the installation belongs to the Claude GitHub App. Kenji therefore labels rows with `claude_approvals` as "Claude Approvals GitHub App" and rows without the field as "Claude GitHub App".